**A project ID alone will not list its chats**

Holding only a project ID is not enough to find that project's chats in the Claude Compliance API, for instance before deleting a classic project that still has chats attached. The project filter works only in combination with one or more user IDs, which List organization users supplies. With both in hand, the request is `GET /v1/compliance/apps/chats?user_ids[]={user_id}&project_ids[]={project_id}`, where `user_ids[]` is the companion that `project_ids[]` depends on.